**Measuring how complete an ASM conversion is**

A laboratory instrument export may lack some of the fields that the Allotrope Simple Model (ASM) defines, so a converted file can be partial. The advice in the instrument-data-to-allotrope skill of Anthropic's bio-research plugin is to report completeness. Its ASM schema overview expresses that as a percentage, `len(found) / len(expected_fields) * 100`, where `found` is the set produced from `extract_all_fields(asm)`. Along the way the absent fields are computed as `missing`, though only the percentage is returned. The sample function that does this is called `report_completeness`:

```python
def report_completeness(asm, expected_fields):
    found = set(extract_all_fields(asm))
    missing = expected_fields - found
    return len(found) / len(expected_fields) * 100
```